**Counting web searches in Claude Enterprise usage data**

To see how many web searches a usage row covers in the Claude API's legacy Claude Enterprise token usage report, look one level down rather than at the row's top-level counts. A row from `GET /v1/organizations/analytics/usage_report` with ten searches includes this:

```json
"server_tool_use": {"web_search_requests": 10}
```

The count is therefore read from `server_tool_use.web_search_requests`. Access depends on an API key that has the `read:analytics` scope, and because the report is legacy, `GET /v1/organizations/analytics/usage` is the endpoint intended for new integrations.